`unset ANTHROPIC_BASE_URL` belongs directly before the export of an `org:admin` OAuth token for Anthropic's Admin API. If the variable names a proxy or gateway and stays set, that proxy or gateway gets the admin token.

```bash
unset ANTHROPIC_BASE_URL
export ANTHROPIC_AUTH_TOKEN=$(ant auth print-credentials --profile admin --access-token)
```

The unset has a lasting side effect: calls from that shell skip the proxy or gateway. When the admin work is over, set the variable again if it had a value, or close the shell.